A wedding-planning app built in Go keeps two Claude API clients. They are identical except that the second one, used only to draft the final day-of timeline, tries harder when a call fails. The developer would like to delete it.

One client is enough, because the Anthropic Go SDK accepts `option.WithMaxRetries()` in two places. Given to `anthropic.NewClient`, it becomes the retry count for all requests from that client. Added after the parameters of a single call, it replaces the client's value for that request alone.

```go
client := anthropic.NewClient(option.WithMaxRetries(1)) // SDK default is 2

message, err := client.Messages.New(
	context.TODO(),
	anthropic.MessageNewParams{
		MaxTokens: 1024,
		Messages: []anthropic.MessageParam{
			anthropic.NewUserMessage(anthropic.NewTextBlock("Draft the day-of timeline.")),
		},
		Model: anthropic.ModelClaudeOpus5_6,
	},
	option.WithMaxRetries(5),
)
```

The timeline request gets up to five retries, while every other call stays at one.